An unset environment variable does not make a C# Claude client fall back to the profile from `ant auth login` if the resulting null is assigned as the key. In the Anthropic C# SDK the assignment alone, whatever its value, ends the profile lookup. Throwing on a missing variable makes the problem visible at construction:

```csharp
AnthropicClient client = new() {
    ApiKey = Environment.GetEnvironmentVariable("MY_API_KEY") ?? throw new Exception("MY_API_KEY is not set")
};
```

The property is `ApiKey`. It belongs only in code that has to inject one particular key, and its value must never be hardcoded.